**League tables built from match reports**

Volunteers in an amateur football league type up match reports, and Claude records goals and cards using strict tool calls, where the output is meant to match the app's schema. The code writes results to the league table without looking at why a response stopped. A move to a model later than Claude 5.5 is planned.

On December 21, 2026, Anthropic announced a new stop reason for those later models:

```text
schema_enforcement_failed
```

In rare cases, a response with strict tool calls or structured outputs can stop with this value, which means that the output didn't match the schema.

Two tasks come before the model switch. The developer updates the SDK, and adds code that checks for `schema_enforcement_failed`, for example by holding that match report for a person to review rather than saving it.